Reordering a list of predefined subagents in Anthropic's Terraform provider can change which agent version is used. An entry without an explicit version jumps to the latest when it shifts position or gets a different `id`. Otherwise it remains on whatever was latest at the time the agent was added, and deleting an explicit value leaves the current version in place. These rules govern the `version` field of `agent` entries in `subagents.enabled.predefined_agents`, under `multiagent.multiagent_20261001` on `anthropic_beta_agent`. Swapping these two entries, each referring to another such resource, moves both to the latest.

```terraform
predefined_agents = [
  { agent = { id = anthropic_beta_agent.researcher.id } },
  { agent = { id = anthropic_beta_agent.writer.id } },
]
```